**Who deploys a manufacturing connector**

An engineer, a DBA or the IT team puts the connector into service; Claude supplies only the artifact they deploy, which may be an API wrapper, a database view definition, a Zap specification or an export specification. To keep that division visible, a customer who says "build us the connector," or whose request for write scope is refused, always reads the words "A Claude skill produces artifacts; it does not stand up or host infrastructure." This requirement belongs to `custom-connector`, a skill in Anthropic's Claude for Manufacturing plugin.